**Why a cut-off `-p`, Agent SDK or cloud turn keeps going**

A broken stream does not always end an unattended Claude Code turn. In a `-p` run, an Agent SDK run or a cloud session, Claude Code picks up from the partial output when the interrupted main-conversation response holds text and no tool calls. These continuations are limited. Once none remain, the turn shows the notice that ends in "The response above may be incomplete." Versions earlier than v2.1.246 behaved differently: the very first interruption closed a non-interactive turn with that notice.